The **Continue with Claude** path of connector sign-up (signing in with Claude, beta, on Claude Platform) can be exercised on a test server in four moves:

1. Add the test server to Claude as a custom connector and connect it.
2. When the browser reaches your authorization endpoint, append `&idp_hint=claude` to the URL.
3. Load the URL again.
4. If you built a **Continue with Claude** page, click its button.